`API key has been deactivated.` from the Claude Compliance API means the key was either disabled or deleted, and the remedy depends on which. A disabled Compliance Access Key is re-enabled at `claude.ai/admin-settings/api-access` (**API** under **Organization settings**). A disabled Console Admin API key is re-enabled at `platform.claude.com/keys/admin-keys`. Under Centralized Management, a parent organization owner handles keys that work across all organizations. A deleted key cannot be restored, so create a new one.